**One of my Claude Code plugins shows both "Configure" and "Configure options". Isn't that the same menu item duplicated?**

No, they edit different settings, and a single plugin can show both in its details menu on the **Installed** tab of `/plugin`.

**Configure options** belongs to the plugin itself. Claude Code shows it when the plugin's manifest declares `userConfig` options that you can change, and selecting it opens the dialog for those options.

**Configure** belongs to an MCP server packaged with the plugin. It appears when a marketplace plugin includes a bundled MCP server, and it sets that server's own `user_config` settings.

The spelling differs too: `userConfig` is the declaration in the plugin's manifest, while `user_config` is the bundled server's. Both items appear only for plugins that take settings.